**What comes back after registering a tunnel certificate**

Yuki keeps a spreadsheet of the certificates her game studio has uploaded for its MCP tunnels and fills it in by hand. She would like her existing script to record the details itself.

Create Tunnel Certificate on the Claude Admin API (`POST /v1/organizations/tunnels/{tunnel_id}/certificates`, beta header `mcp-tunnels-2026-05-19`) returns a `BetaOrganizationTunnelCertificate` object with seven fields:

- `type`, always `"tunnel_certificate"`
- `id`, for example `tcrt_01JmWq4ZxnBvR7tKpY2sLdH9`
- `tunnel_id`, the Tunnel the certificate is registered against
- `fingerprint`, a SHA-256 fingerprint in lowercase hex
- `created_at`, `archived_at` and `expires_at`, RFC 3339 datetime strings, of which the last two can be `null`

Yuki's script can write these values straight into her columns. The endpoint is deprecated and will be removed after a migration window; new integrations should use `/v1/tunnels` on the Claude API.